**Getting Claude to work on files stored on your computer**

If the files for a Claude Cowork task live in a folder on your own machine, use Claude Desktop, since working in a local folder needs the desktop app. On claude.ai, the picker under the message box says **Project** and shows projects. In Claude Desktop, on an account with separate **Chat** and **Cowork** options, choose **Cowork** first, then click **Project or folder**. Pick a listed folder there, or browse to another one through **Add folder**, the entry at the end of the menu.